**My compaction summaries sometimes stop mid-sentence, and once there was none at all. The Claude API gave me no error. I figured my output limit only applied to the reply?**

It applies to the summary as well. Under threshold compaction (beta), where the API summarizes older context at a token threshold, the request's `max_tokens` also caps the summary. A limit that is too low can leave the summary cut off or missing, and the API returns no error when that happens, so error handling won't alert you. Raise the limit. The name depends on your SDK: it is `maxTokens` in Java and PHP, and `MaxTokens` in C# and Go. On Claude Opus 5.6, use at least 16,000.